**Q: When `siege` falls back to an earlier proved goal, is that result just listed among the lesser results?**

No. In the draft step of the math-proof plugin's `siege` skill, a goal that was proved and later raised, once it becomes the fallback, is stated as the theorem of `proof.md`. The judge sub-agent writes its complete argument in full from the result files that the claims ledger names for it. Where the ledger names a `.partial.md` file, the notes of a worker that was cut off, the judge takes the text from the verify query files that carried it and whose answers certified it. The raised goal comes afterwards as a statement that was attempted, with whatever was established toward it, and the Status section says which is which.